**How do I turn thinking on (or off) for Claude Sonnet 5.6?**

*New to the Claude API. What do I send so that Claude Sonnet 5.6 thinks before answering, and can I switch it off for simple calls?*

You don't need to send anything. Claude Sonnet 5.6 runs every request with adaptive thinking, the one thinking mode it uses, and there is no way to disable it, even for simple calls. Two request forms give you adaptive thinking. You can omit the `thinking` field entirely (the field is named `Thinking` in the C# and Go SDKs), or you can state the mode explicitly in the request body:

```json
"thinking": {"type": "adaptive"}
```

Code that ran with thinking off on Claude Sonnet 5.5 should move to adaptive thinking at `low` effort.